Claude accepts tasks assigned from a phone. Anthropic's Claude product overview page says that once a task is started there, Claude keeps working in the cloud even when the user's laptop is closed. The user can check in, redirect or review the result from anywhere. This comes automatically with Pro, Max, Ultra and Team plans, and Enterprise plans can opt in.